Ctrl+O shows or hides detail in the terminal view of `ant beta:sessions connect` (ant CLI 1.32.0 or later). Detail means tool inputs and results, token usage, and status events from the Claude Managed Agents session. The `--verbose` flag, or `-v`, starts the view with detail already shown. Page Up and Page Down scroll the transcript. Scrolling up pauses following, and End resumes it.

```bash
ant beta:sessions connect sesn_011CZkZAtmR3yMPDzynEDxu7 --verbose
```